**Q: `path` on a finished download: more information is better, so I fill it in every time, right?**

No, it's conditional. In the browser use tool (`browser_toolset_20260801`) for the Claude API, `path` is an optional field of the `download_completed` entry you place in `state_changes` of the `browser_state` block. Send it only if some other tool in the same environment can actually read the file at that location. The bash tool and the browser's `file_upload` member are two such tools, and a value might look like `/home/user/downloads/price-list.csv`.

If nothing else in the environment can open the file there, drop the field. The `download_id` you assigned, such as `"dl-1"`, then serves as the download's sole identifier.